**Parameters and headers of Get Queue Statistics**

The Claude API's beta Get Queue Statistics endpoint, `GET /v1/environments/{environment_id}/work/stats`, has a single path parameter: `environment_id`, a string that names the environment whose work queue statistics are returned. It accepts three optional headers. `anthropic-version` is a string, `anthropic-beta` is an array of `AnthropicBeta` values, and `anthropic-workspace-id` is a string.